In a Claude for Government tenant that has not yet connected single sign-on, just two kinds of people can sign in: tenant administrators and Primary Owners. They do so by asking the sign-in page to send them an email, which contains a link that works one time. A new tenant administrator relies on this method, the emailed sign-in link, until the connection to the identity provider is in place.